Subscription support is the help Anthropic gives paid Claude subscribers who are having trouble accessing their account. The team can help locate login information, process subscription cancellations and check refund eligibility. One condition applies to these tasks: Anthropic needs to validate details about the account and the payment method used before it can assist.